The send gate of `/oc-status`, a skill in the litigation-legal plugin of Anthropic's claude-for-legal repository, is a closing note on each drafted status email to outside counsel, and it carries a warning. Its wording is: "Do not send unreviewed — even routine weekly check-ins can surface theory, strategy, or concessions the sender didn't mean to put in writing." The warning appears on every markdown draft, including ordinary weekly check-ins.